**Q: I've already tried three screenshot sizes with computer use on Claude Sonnet 5 and I'm out of ideas. Is resolution the only knob I can turn?**

There is another one: effort. The effort parameter trades Claude's intelligence against token spend, giving up capability for faster speed and lower cost as you go down. Claude Sonnet 5 offers `low`, `medium`, `high`, `xhigh` and `max`, and it defaults to `high`. Experimenting with these levels can help tune how the model behaves during computer use, in addition to whatever image resolution you settle on. The ideal settings vary by use case, so test effort levels on your own tasks the same way you tested screenshot sizes and compare the results.